**`--auth` keeps the scope on a `wag` credential**

`--auth` is the `ant` CLI flag that should carry the `auth` object when creating a credential for workload authorization grants (beta) in self-hosted Claude Managed Agents. Some `ant` releases discard `scope` from standard input and report no error.

```bash
ant beta:vaults:credentials create \
  --vault-id vlt_011CZkZDLs7fYzm3hXhGLUvx \
  --display-name Tickets \
  --beta managed-agents-2026-04-01,self-hosted-2026-12-01 \
  --auth '{type: wag, mcp_server_url: "https://mcp.example.com/tickets", scope: "tickets:read"}'
```

Afterwards, read the response. A scope or tenant that you sent but that returns missing or `null` means the credential must be deleted and added again.